The Zoom REST API and RTMS have different authorization requirements, according to the "Retrieve Meeting Details and Subscribe to Events" guide in the partner-built Zoom plugin for Claude. The REST API needs either the `meeting:read:admin` or the `meeting:read` OAuth scope. RTMS, the real-time media pattern used for transcription and recording bots, needs `meeting:read:admin` and also an RTMS-enabled account.